Every earnings season, Marcus, an analyst at a hedge fund, spends long evenings putting new numbers into his models. Down the hall, an operations colleague checks that positions and cash match. Both would rather put those hours elsewhere, and Marcus asks his portfolio manager what AI would change for them.

Anthropic's guide "The AI investment firm" names these two jobs, updating models after earnings and reconciling positions and cash, as examples of routine, time-consuming work. Its argument is that Claude takes the first pass on such work. People can then spend more of their time on the decisions that determine returns and on carrying those decisions out. In Marcus's case, Claude would do the initial model update after earnings, and more of his hours would go to investment decisions and acting on them.